The Claude page in the Google Cloud console lives at https://console.cloud.google.com/agent-platform/claude-platform. To work with Claude Models on Google Cloud (Anthropic managed) there, choose your project and then choose **Anthropic managed**. The page supports three setup tasks: enabling the two required services (`claude.googleapis.com` and `anthropic-managed-claude.cloudpartnerservices.goog`), starting the Anthropic organization setup with **Activate**, and opening the Claude Console once the organization is active.